**Q: What are "async tools" in Managed Agents? Stable or beta, and do they sidestep my permission settings?**

Async tools belong to Claude Managed Agents and are in beta, under the beta header `managed-agents-2026-04-01`. With async tools, the agent calls its tools from scripts.

Scripts don't sidestep permissions. Permission policies apply to each call that a script makes, so a call that needs confirmation won't start until you allow it, whichever script it comes from. The thing to adjust to is the scope of that hold: it covers the one call and any code that needs its result. The agent, its other scripts, and the script's remaining calls can carry on in the meantime, although the server can delay a call.